**The notice does not prove that a comment exists**

Seeing a notice about an unloaded comment on an attestation tells you neither that this attestation has a comment nor that your role is too limited. claude.ai's Security posture page puts it on all attestations alike, and it is independent of role, which means Owners can encounter it too. The notice reads "This attestation may have a comment that couldn't be loaded."